**Multiagent sessions carry one budget**

A multiagent session in Claude Managed Agents (beta) has exactly one session budget, the hard spend ceiling measured at public list rates. All of the session's threads draw on it together, and no thread can be given a cap of its own. Pricing follows the model that actually served each thread, so two threads on different models are priced at their respective rates. Consultations with the advisor count against that same budget and are priced at the advisor model's rates.